**Get Skill on Google Cloud (Anthropic managed)**

Get Skill on Google Cloud (Anthropic managed) returns one skill by ID from the host `claude.googleapis.com`. The URL contains the project, the location `global` and the workspace ID, followed by `invoke/v1/skills/` and the skill ID. Authentication is a Bearer token printed by `gcloud auth application-default print-access-token`.

```bash
curl https://claude.googleapis.com/v1/projects/$ANTHROPIC_GOOGLE_CLOUD_PROJECT/locations/global/workspaces/$ANTHROPIC_GOOGLE_CLOUD_WORKSPACE_ID/invoke/v1/skills/$SKILL_ID \
    -H 'anthropic-version: 2026-10-21' \
    -H "Authorization: Bearer $(gcloud auth application-default print-access-token)"
```